**Briefing: what a passing OpenShell proof leaves open**

*Subject:* the `openshell-policy` quickstart in anthropics/claude-quickstarts, which proves each NVIDIA OpenShell sandbox's network policy against a ceiling, a signed file setting the most access a kind of Claude Managed Agent may hold.

*What the proof establishes.* For the rule shapes the prover models, a policy inside its ceiling permits no binary, host, port, method or path beyond those the ceiling permits.

*What it does not cover.* Query strings, headers, bodies and traffic after an upgrade fall outside it, as does whatever the agent did with a request that was allowed. These gaps match the quickstart's warnings to ceiling authors. Marking a host `access: read-only` limits the agent to GET, HEAD and OPTIONS on every path, but data can still leave in a query string, a header or a GET body and reach the host's operator. When a server accepts a WebSocket upgrade by answering 101, OpenShell stops checking and relays bytes both ways, so such a host should be allowed only if that is accepted.

*Whose account is on the other end.* A ceiling entry for `github.com` or an object store covers every account on that host. An attacker can own one of them and hand the agent credentials for it in the prompt. The quickstart recommends pinning paths to the organization with a pattern like `/repos/<org>/**`, and permitting write methods on a shared host only under a path of that kind.

*Who wrote the files.* The proof is a comparison of two files, and it is worth as much as the distance between their authors. If the person who writes the policy also wrote the ceiling, or the ceiling simply equals the policy, the result proves nothing.